**I figured Claude reads a Skill's complete instructions up front, the moment it's available. When does that actually happen?**

It happens later than that. Agent Skills on the Claude API use progressive disclosure, meaning that information about a Skill is loaded in levels. At the first level, Claude loads only metadata (each Skill's name and description) to learn which Skills exist. The second level comes when Claude decides that a Skill is relevant to the task, and only at that point does it load the full instructions.

For example, send `claude-opus-5-6` a Messages API request with the `pptx` Skill in `container.skills`, the code execution tool in `tools` and a prompt asking for a presentation. It determines that the PowerPoint Skill applies, loads the full instructions, and then runs the Skill's code to create the presentation.